The "Fast Decision Tree" in the general skill runbook of the Zoom plugin for Claude, from Anthropic's knowledge-work-plugins repository, addresses uncertainty between two Zoom product paths, the Meeting SDK and the Video SDK. It says to route by UX model, and it frames the choice as "Zoom meeting UI vs fully custom session".